Anthropic credentials are within reach of a Terraform provider while it runs, so a provider installed from an unofficial address could read them. Anthropic's README for the anthropics/terraform-provider-anthropic repository gives this warning and names exactly one official address. When a configuration declares the Anthropic Terraform provider, its `source` argument should therefore be the following value and no other:

```hcl
anthropic = {
  source  = "anthropics/anthropic"
  version = "~> 0.5.1"
}
```